**How to prepare a first pull request to Claude for Financial Advisors**

Claude for Financial Advisors is Anthropic's plugin of advisor workflows for Claude Cowork, published on GitHub as anthropics/claude-for-financial-advisors. Its CONTRIBUTING.md warns that the repository is a reference implementation and is not actively maintained or monitored, so a pull request may never get a response. The steps below serve anyone forking or adapting the plugin, and they apply to any pull request that does get reviewed.

1. **Check the change for client data.** None is allowed in the repository. Demo material has to be clearly fictional, and real statements, holdings, names and account numbers stay out even when they have been redacted.
2. **Validate three files before pushing.** Confirm that each of these is valid JSON:

```
.claude-plugin/plugin.json
.claude-plugin/marketplace.json
.mcp.json
```

3. **Check relative paths.** Each skill is defined in a `SKILL.md` file, and every relative path that such a file references must exist.
4. **Open the pull request and sign the CLA.** On a contributor's first pull request, the CLA Assistant bot comments with a link to `CLA.md` and asks for confirmation. The check passes once the contributor replies with this text:

```
I have read the CLA Document and I hereby sign the CLA
```

Signing is needed only once.

5. **Expect a URL probe if connectors changed.** Connectors, the plugin's links to third-party systems, are declared in `.mcp.json`. When a pull request touches that file, the `check-mcp-urls` workflow probes every connector URL.